A clinical researcher named Tomás has never typed a prompt into any AI tool. He assumes that AI training is meant for programmers and bioinformaticians, so when a colleague mentions a course he asks whether a beginner who works with patients would be lost in it.

He is part of the intended audience. The Claude Academy course AI Fluency for Scientists (beta) is for working scientists in the life sciences, and it names three kinds: bench, computational and clinical. No AI experience is needed.

Tomás can therefore enroll without preparation, and so can the technician at the bench down the hall and the computational biologist who builds the group's analysis pipelines. The stated audience is life scientists, so a physicist or a historian falls outside the group that the course was written for.